`ANTHROPIC_DEFAULT_{OPUS,SONNET,HAIKU}_MODEL_SUPPORTS` names a family of environment variables, one each for Opus, Sonnet and Haiku, added in Claude Code 2.1.84 (March 26, 2026). They override effort and thinking capability detection for pinned default models on the third-party platforms Bedrock, Vertex and Foundry. The same release added `_MODEL_NAME` and `_DESCRIPTION` variants, which customize the label shown in the `/model` picker.